**My script caps `input_tokens_per_minute` on every group in a workspace, web search and batches included. Is that the right model?**

No. In Claude Platform's Rate Limits API, part of the Admin API, each rate limit group has a `group.type`, and that type determines which limiter types `POST /v1/organizations/workspaces/{workspace_id}/rate_limits/{rate_limit_id}` lets you set:

- A `web_search` group takes `tool_uses_per_second` and nothing else.
- A `batch` group takes `requests_per_minute` and nothing else.
- A `model_group` takes `requests_per_minute`, `input_tokens_per_minute`, `output_tokens_per_minute`, `input_tokens_per_minute_cache_aware`, `tokens_per_minute` and `tokens_per_day`. It also takes the fast mode types where the list endpoints show them for your organization.

Token caps therefore belong on model groups, so have the script branch on `group.type` before it builds `limits`. Setting workspace rate limits is not available on Claude Platform on AWS.